**Format for `claudeMd` in Claude Code managed settings? Path, array, or what?**

Neither a path nor an array: it is one string holding the text itself. Write it just as you would write a CLAUDE.md file, Markdown and all, and encode each line break as `\n`. This `managed-settings.json` deploys a heading and two rules as a list:

```json
{
  "claudeMd": "# Engineering rules\n\n- Always run make lint before committing.\n- Never push directly to main."
}
```

Claude Code loads the string as organization-managed memory, ahead of user and project CLAUDE.md files. The key is valid only in managed settings, not in user, project or local ones.